`name`, a human-readable string, and `model`, the Claude model ID, are all that a Claude Managed Agents agent object must contain. The object has nine fields in total, and the other seven are optional: `system`, `tools`, `mcp_servers`, `skills`, `description`, `multiagent` and `metadata`. This body for `POST /v1/agents` supplies both required fields and nothing else:

```json
{
  "name": "Minimal agent",
  "model": "claude-opus-5-6"
}
```